**Test plan: refusal handling for a Claude API document pipeline**

The pipeline under test is written in Python and calls `claude-sonnet-5-6`, with live traffic during the day and batch requests overnight. Live calls use server-side fallback, which retries a declined request on another model. Each case below feeds the handler a simulated refusal, a response with `stop_reason` set to `refusal`.

**Case 1: a benign request is declined with no fallback attached.** Expected: the request is retried on a different model. Server-side fallback, client-side fallback, and hand-written retry code are all valid routes, so the test asserts only that a second model was tried.

**Case 2: the category is excluded.** Server-side fallback has categories that it never retries. Expected: the handler accepts that a refusal can arrive with fallback enabled, and it resends only when the category allows.

**Case 3: fallback is set to `"default"` and no model is recommended.** Default routing lacks a model for some categories. Expected: the handler copes with the refusal and does not assume that a model was suggested.

**Case 4: the fallback model is overloaded.** Use this partial fixture, with a placeholder value:

```json
{"stop_reason": "refusal", "stop_details": {"recommended_model": "<model name>"}}
```

When rate limiting or overload keeps the fallback model from running, `stop_details.recommended_model` names a model. Expected: the handler reads that field to identify the cause. Repeat the case for rate limiting.

**Case 5: an overnight batch reports no errors.** Include one refused request among the results. Its result type is `succeeded`, exactly like an answered one. Expected: the collector examines `stop_reason` on each succeeded result, sets the refused request aside, and resends it.